**Eleven models against eight**

Claude Opus 5, Claude Opus 4.6 and Claude Sonnet 5 each accept four routing prefixes on Amazon Bedrock, with `au` among them and `jp` missing. They account for the whole difference between the two lists in Anthropic's table. The remaining models with `au` are Claude Haiku 4.5, Haiku 5.5, Sonnet 4.6, Sonnet 5.5, the deprecated Sonnet 4.5, Opus 4.7, Opus 4.8 and Opus 5.5. These take `global`, `us`, `eu` and `au`, and they are the only ones listed with `jp`.